Code that handles recording states in the Zoom Video SDK for Windows has five cases to cover: `Recording_Start`, `Recording_Stop`, `Recording_Pause`, `Recording_Connecting` and `Recording_DiskFull`. These constants appear in that order in the Windows API reference of the partner-built Zoom plugin, a Claude plugin for planning, building and debugging Zoom integrations. The C++ enum that holds them is `RecordingStatus`.

```cpp
RecordingStatus status = Recording_DiskFull;
```